**Q: I put `"model": "claude-sonnet-5"` in our Claude Code settings, so everyone is locked to Sonnet 5. Anything else I need?**

They aren't locked. The `model` setting is an initial selection: it decides which model is active when a session starts, and it enforces nothing after that. Any user can open `/model` and choose Default, and Default resolves to the system's runtime default no matter what `model` says.

Default is constrained only when other settings apply to it. One is `enforceAvailableModels`, which extends an `availableModels` allowlist to the Default option. The others are the keys that block specific versions, `deniedModels` and `availableModelsMatch`, which belong in managed settings and require Claude Code v2.1.283 or later.